**`client.beta.messages.tool_runner(..., stream=True)`**

The tool runner, a beta helper in the `anthropic` Python SDK for the Claude API, drives the loop of model turns and tool calls. Adding `stream=True` changes what the loop hands back: one stream per turn. Your code reads that stream event by event, and afterwards `get_final_message()` gives the whole accumulated message for the same turn.

```python
runner = client.beta.messages.tool_runner(
    model="claude-opus-5-6",
    max_tokens=64000,
    tools=tools,
    messages=messages,
    stream=True,
)
for stream in runner:
    for event in stream:
        print(event.type)
    message = stream.get_final_message()
```